To speak with Claude in a Claude Code session from a phone, open a cloud session in Claude Mobile and tap the sound wave symbol, which is the voice mode icon. A missing icon there calls for an app update, and the X ends the call. At claude.ai/code or in Claude Desktop, the equivalent steps are opening a session, clicking "Talk to Claude" in the prompt box, and later clicking "End call." These steps run a Claude Code voice call, in beta on Pro, Max, Ultra, and Team plans.